To present several years of a company's accounts on a common basis, five tasks are assigned to Claude: use the same line item names in every year, standardize how revenue recognition is treated, find and document one-time charges, record any changes in accounting policy, and, if needed, build an "Adjusted EBITDA" reconciliation. This list begins the Data Normalization and Standardization phase of datapack-builder, the skill for Excel data packs in the investment-banking plugin of anthropics/financial-services.